The `plugins` list in the Claude Agent SDK's init message, the system message with subtype `init`, shows which plugins loaded. It matters because a plugin whose path doesn't exist is skipped: the session continues and that plugin is absent from the list. TypeScript code can print the list to confirm each plugin:

```typescript
import { query } from "@anthropic-ai/claude-agent-sdk";

for await (const message of query({
  prompt: "Hello",
  options: { plugins: [{ type: "local", path: "./my-plugin" }] }
})) {
  if (message.type === "system" && message.subtype === "init") {
    console.log("Loaded plugins:", message.plugins);
  }
}
```